**`work_secret=`, `workSecret` and `WorkSecret`**

`work_secret=` (Python), `workSecret` (TypeScript) and `WorkSecret` (Go) pass the per-session secret explicitly to the self-hosted Claude Managed Agents SDK worker. They are optional in a per-session container. Called with no arguments, `EnvironmentWorker.handle_item()` takes the secret from `ANTHROPIC_WORK_SECRET`, and the session, work and environment IDs from `ANTHROPIC_SESSION_ID`, `ANTHROPIC_WORK_ID` and `ANTHROPIC_ENVIRONMENT_ID`. The secret goes only into the sandbox serving that session and must never be logged. Running on the secret alone requires Python SDK 1.5.0, TypeScript SDK 0.125.0 or Go SDK 1.72.0 or later.